A recruiter's in-house developer wanted alerts for two interview calls, yet his live Zoom feed reports every meeting in the company.

Zoom WebSocket subscriptions are account-level, according to the Zoom plugin's guide "Retrieve Meeting Details and Subscribe to Events" (anthropics/knowledge-work-plugins), so its example marks filtering as critical. The handler reads the meeting ID from each event's payload and returns without processing unless the ID is in a `trackedMeetings` Set:

```javascript
const trackedMeetings = new Set();

// inside handleWebSocketEvent
const meetingId = String(payload?.object?.id);

if (!meetingId || !trackedMeetings.has(meetingId)) {
  return;
}
```

IDs enter the set through `trackMeeting(meetingId)`, which fetches the meeting's details from the REST API and then stores the ID as a string:

```javascript
const meeting = await getMeetingDetails(meetingId);
trackedMeetings.add(String(meeting.id));
```

Both sides use `String(...)`, so the stored and incoming values are compared as strings. When `meeting.ended` arrives, the handler runs `trackedMeetings.delete(meetingId)`.